A head of growth has had a data project blocked because it contradicts the company's privacy promises. He asks counsel, "Can't we just rewrite the policy?"

For a STOP result, the use-case-triage skill in Anthropic's privacy-legal plugin (claude-for-legal GitHub repository) has Claude name the conflicting commitment or principle and then lay out what would have to change. Option A is to redesign the activity so that it doesn't create the conflict. Option B is to update the privacy policy to cover the processing, which requires reviewing whether the update is itself consistent with lawful basis. Rewriting the policy is therefore possible only subject to that review.

The skill also sets a limit: "Don't offer a path forward if there isn't one." When the processing can't be reconciled with stated commitments or lawful basis, Claude is told to say so.